A developer adds automatic tagging to a secondhand-furniture marketplace using Claude Haiku 5.5. From an old project they paste a helper that caps the model's reasoning at 1024 tokens, and every listing fails with a 400.

The pasted helper sends a fixed thinking budget, a form meant for older Claude models:

```python
thinking={"type": "enabled", "budget_tokens": 1024}  # 400 on Claude Haiku 5.5
```

Claude Haiku 5.5 supports adaptive thinking only, the mode of extended thinking (reasoning before the answer) that takes no token budget. Any Claude API request to it containing `budget_tokens` returns a 400.

Because adaptive thinking is on by default for Claude Haiku 5.5, nothing needs to replace the helper. In the Python SDK, the developer removes that `thinking` argument from `client.messages.create()` and sends the model, `max_tokens` and `messages`; the tagging requests then run with adaptive thinking.